The initiating-coverage skill in Anthropic's financial-services repository defines the output of Task 5 (Report Assembly) as a Comprehensive Equity Research Report in .docx format. Its length is set at 30-50 pages, with 30 as the minimum, and its word count at 10,000-15,000 words, with 10,000 as the minimum. The document embeds 25-35 chart images and contains 12-20 comprehensive tables.